Usage limits apply when a person asks Claude by voice to write a document, make a presentation or update a spreadsheet, because Anthropic states that such tasks count toward those limits. The plans listed for access are Pro, Max, Ultra and Team. Both conditions belong to the beta for giving Claude tasks in voice mode, published in the Claude changelog on December 11, 2026.